**How do I get rid of the gray text that tries to guess what I'll type in Claude Code?**

That grayed-out text in the prompt input is a prompt suggestion. Switch the feature off by setting `CLAUDE_CODE_ENABLE_PROMPT_SUGGESTION` to `false` before you launch:

```bash
export CLAUDE_CODE_ENABLE_PROMPT_SUGGESTION=false
claude
```

There is also a **Prompt suggestions** toggle in `/config`, which writes the `promptSuggestionEnabled` setting. When the two disagree, the environment variable wins, so suggestions stay off with the variable at `false` even if the toggle is on. A shell `export` lasts for that terminal session only; put the line in your shell's profile file to apply it every time.